**Always-on worker or webhook-driven wake: choosing for a Managed Agents self-hosted sandbox**

In Claude Managed Agents, an environment created with `config.type: "self_hosted"` keeps the agent loop on Anthropic's side and runs tools on your infrastructure. A worker that you operate claims work items from Anthropic's work queue and executes the tool calls. That worker can be started in two ways.

The first is an always-on process. `EnvironmentWorker.run()` polls the queue and loops until it is cancelled. Choose it when you want one long-lived process to do the polling.

The second is webhook-driven wake, which replaces the permanent loop. The queue is processed only when a webhook reports that a session run has begun. Four steps make up this pattern:

1. Register a webhook for the `session.status_run_started` event.
2. Verify each delivery when it arrives.
3. Drain the work queue with the SDK's work poller.
4. Pass every claimed work item to `handle_item()`.

Webhook-driven wake brings an obligation that the always-on loop does not have. A session run lasts longer than the webhook delivery timeout, so the HTTP handler cannot wait for the drain. It acknowledges the delivery and leaves the drain running as a background task, and your process has to stay alive until that task completes.

The poller is also configured to finish. In the beta Python SDK interface, `client.beta.environments.work.poller(...)` takes `drain=True`, which ends the iteration once the queue is empty, and `block_ms=None`, which makes the polling non-blocking. Each webhook therefore starts a piece of work with an end point, where `.run()` would continue until cancelled.